**The artifact list in a Claude data export**

The artifact list in a Claude data export gives a link to each artifact. It can also carry details such as title, description, type, dates, view counts, and how many people each artifact is shared with. Deleted artifacts are omitted. So are legacy artifacts, meaning those made in a chat before September 16, 2026, though the text of a legacy artifact is usually in its chat.